Olu administers his company's AWS account. The search team is building a Claude assistant over internal documents and asks him to set up, on AWS, the model that turns text into vectors for retrieval. Those vectors are embeddings, and the Claude Cookbook guide "Retrieval augmented generation" (July 2, 2024) uses embeddings from Voyage AI. Its evaluation answers give these steps for deploying Voyage AI embeddings through AWS Marketplace:

1. Subscribe to the model package on AWS Marketplace.
2. Agree to the terms.
3. Get the Product ARN, the AWS identifier of the package, for your region.
4. Create a JupyterLab space in SageMaker Studio.
5. Upload Voyage's notebook and follow it to deploy.

At step 3, Olu needs the ARN that matches his own region. The steps reflect the process as described in July 2024.